What happens to the message of an exception that a tool raises without using the SDK's own error class? In the Anthropic TypeScript SDK, it ends up as a text content block. For instance, a tool defined with the beta helper `betaZodTool` might execute `throw new Error("Database unreachable")` inside its `run` function, and the words "Database unreachable" would be converted to text content. This conversion applies to a plain `Error`, as opposed to `ToolError`, the class meant for sending tool errors back to the model.